Adding a screenshot or a line of text to a successful tab operation is a mistake in the Claude API's browser use tool (`browser_toolset_20260801`). The result's `content` must be a single `browser_state` block, from which the API composes what Claude reads. A failed tab operation drops that block and returns plain error text with `is_error: true`. Four tab management members follow this pattern: `new_tab`, `switch_tab`, `close_tab`, and `list_tabs`.